Priya manages rental apartments and has an application PDF with printed labels but no fillable fields. She wants to know how Claude decides where a tenant's surname should start and stop so that it sits beside "Last Name".

FORMS.md in the pdf skill of the anthropics/skills repository answers this under Approach A, Structure-Based Coordinates, used when the extraction script found text labels. The entry box, the rectangle that receives the text, is calculated from the extracted label positions:

- entry x0 = label x1 + 5, a small gap after the label
- entry x1 = the next label's x0, or the row boundary
- entry top = the same as the label's top
- entry bottom = the row boundary line below, or label bottom + row_height

In the FORMS.md sample, the label box `[43, 63, 87, 73]` ends at 87, so the entry box `[92, 63, 260, 79]` starts at 92 and shares its top of 63.